Application Default Credentials is how the SDK clients for Claude Models on Google Cloud (Anthropic managed), which are in beta, obtain a Google access token. It covers three common setups: a `gcloud` sign-in for local development, the attached service account for code running on Google Cloud, and `GOOGLE_APPLICATION_CREDENTIALS` for a key file. Google's Workload Identity Federation and service account impersonation work through the same mechanism. The local sign-in command is:

```bash
gcloud auth application-default login
```